A dashboard that shows token usage beside the spend limit applying to each member draws on two separate APIs in Claude Enterprise. Usage reports come from the analytics APIs, and limits come from the Spend Limits API. The dashboard can still run on one credential, since scopes from several APIs are allowed on the same Enterprise Admin API key. For this case the primary owner selects `read:spend_limits` and `read:analytics` together.